**My company has Claude Team. Under Settings > Privacy there's no "Export data" button, though I had one on my personal account. Bug?**

More likely it's an organization setting. On Claude Team and Enterprise plans, members can export their own chats only after an Owner or Primary Owner turns on "Allow members to export their own data" for the organization. Ask an owner whether that setting is on. Once it is, you follow the same steps as an individual user: open Settings > Privacy on the web app or Claude Desktop, click "Export data", and wait for the emailed download link. If you are the Primary Owner yourself, the button doesn't appear in your personal settings.